"I gave the bot permission to see when people tag it, but my server hears nothing and there's no error," a marketing-ops specialist tells her teammate while setting up the Slack × Claude Managed Agents bridge from Anthropic's claude-quickstarts repository.

She has finished one of two separate pages. Adding `app_mentions:read` under **OAuth & Permissions → Bot Token Scopes** grants the Slack app permission to see mentions. It does not cause Slack to deliver them.

Delivery is configured on a second page. She opens **Event Subscriptions**, toggles it **On**, sets the Request URL, and adds `app_mention` under "Subscribe to bot events." The quickstart's skill.md warns that skipping this page produces zero deliveries with no error anywhere, which matches the silence she saw.